Smooth transitions in a custom Zoom meeting layout call for `requestAnimationFrame`, and animations should run with as few `drawImage` calls as the developer can manage. A background is best prepared ahead of time by pre-rendering it to one canvas image. These recommendations concern performance in apps that use the Zoom Layers API, and they come from the Immersive Experiences guide in the partner-built Zoom plugin of Anthropic's knowledge-work-plugins repository.